**Turning model outputs into pass or fail results**

When each output in a test needs one of two labels, "correct" or "incorrect", a language model can assign them. It needs two inputs, the content under review and a detailed rubric, plus an instruction to check the first against the second. Using an LLM such as Claude as a grader works this way, according to evaluation answers in the July 2, 2024 Claude Cookbook guide "Retrieval augmented generation".